`anthropic-beta` and `x-stainless-helper` are the two headers in the Claude SDKs that hold a list of values, according to the CLAUDE.md contributor file of the anthropics/anthropic-sdk-typescript repository. In both headers the values are comma-joined. For `x-stainless-helper` the file adds an instruction for contributors: merge its values through the helper that already exists. The statement appears among the rules that the Claude SDKs share.